Order matters inside a Python handler for Claude Managed Agents webhooks. Authenticity comes first: an exception from the beta method `client.beta.webhooks.unwrap()` ends the request with `"invalid signature", 400`. Repeats come second and are caught by checking `event.id`. Only then does the handler set `data = event.data` and branch with `match data.type:`, finishing with `"", 204`. In Flask, these steps live in a function decorated with `@app.route("/webhook", methods=["POST"])`, which begins:

```python
try:
    event = client.beta.webhooks.unwrap(
        request.get_data(as_text=True),
        headers=dict(request.headers),
    )
except Exception:
    return "invalid signature", 400
```